**Reviewing a pull request: right after the Claude API tool loop exits, the code displays the last response to the user as the answer. Anything wrong with that?**

Yes, it skips a check. The client tool loop continues while `stop_reason` is `"tool_use"`, the value indicating that Claude wants your application to run tools, and it exits on every other value. An exit therefore has two possible meanings: Claude produced its final answer, or Claude stopped for a different reason. Values such as `"end_turn"`, `"max_tokens"`, `"stop_sequence"` and `"refusal"` all end the loop. Ask the author to read `stop_reason` after the loop and have the application handle the cases where Claude stopped without finishing, instead of treating every exit alike.